Comparing two files is worth only as much as the distance between their authors. If one person writes both an agent's policy and its ceiling, or the two are identical, the comparison establishes nothing. Even with separate authors, the guarantee covers binaries, hosts, ports, methods and paths for rule shapes the prover models, and leaves out headers, bodies, query strings, post-upgrade traffic and the agent's use of permitted requests. Those are the limits of the inside-the-ceiling proof in the openshell-policy quickstart for NVIDIA OpenShell in anthropics/claude-quickstarts.